**Can two different Claude models contribute to a single streamed answer?**

*I'm building a dashboard that attributes each response to a model, and I assumed one stream means one author.*

With server-side fallback enabled, that assumption can fail. The beta feature (header `server-side-fallback-2026-07-01`, on the Claude API and Claude Models on Google Cloud, Anthropic managed) retries a refused request on a different model in the same call. During streaming, that second model may take over after some text has arrived, so one model writes the opening and another continues it.

Any app that labels or logs the model behind a response needs to watch for this handover. The stream marks it with a content block of type `fallback`, whose `to.model` names the model taking over.